**We only have about forty labeled support tickets. I assume we need thousands more before any automated classifier, Claude included, is worth trying?**

That assumption comes from traditional machine learning, where the process does require massive labeled datasets. Ticket classification on the Claude API works differently: Claude's pre-trained model can classify tickets effectively with just a few dozen labeled examples, which is the range your forty tickets fall in. Needing so few labels significantly reduces the time and cost of data preparation. Limited labeled training data is in fact one of the key indicators that a large language model such as Claude is a better choice than a traditional ML approach for a classification task like support ticket routing.